A procurement analyst at a pharmaceutical company is comparing AI vendors and wants to know why one of them picked the model provider it did. For Bluenote, which builds AI agents for life sciences operations, CEO and Founder Fatima Sabar gave the reason in Anthropic's customer case study. "What brought us to Claude was deep alignment around reliable and responsible AI," she said. Her explanation rests on the demands of the field: "In life sciences, the bar is extremely high for accuracy, traceability, interpretability, and data provenance." The analyst can therefore note four criteria that Sabar names: whether outputs are accurate, whether they can be traced, whether they can be interpreted, and whether the origin of the data is known. The case study adds that Bluenote partners with AI leaders who share its commitment to responsibility and precision.